**Why browser tasks use up a plan's limit faster**

Work that Claude does in a browser takes more compute than an ordinary chat, so it draws more heavily on a plan's usage allowance. Workflows that run for a long stretch can draw more again. The allowance is shared across interfaces, which means the limits covering Claude and Claude Code also cover the Claude in Chrome extension.